"Confirm Integration Surface" is the first check in the Video SDK Windows runbook of the partner-built Zoom plugin for Claude (anthropics/knowledge-work-plugins). It asks the developer to confirm that the integration is a Video SDK custom session flow for Windows and not the Meeting SDK. It also asks for verification that UI and state are driven by session events rather than meeting semantics. For wrapper platforms there is an added requirement: JS/native bridge synchronization checks.